Invoice-chase, a skill in Anthropic's Small Business plugin, matches the tone of a payment reminder to the customer's history of paying. Good payers get gentle reminders, and repeat-late payers get firm ones. The skill's reference file `v2_sources.md`, which adds more invoice sources, lists this rule among the things that don't change and states that "the scoring is unchanged".